**New to evals here. What's a "golden set," and is one enough?**

Anthropic's "The Claude Code guide for startups" (August 20, 2026) defines an evaluation "golden set" as a group of verified question-answer pairs that a team uses to verify an agent's accuracy. The guide's advice goes beyond a single set: it recommends that every startup maintain multiple sets of evals for its key use cases and update them regularly. Two purposes are given for doing so, namely preventing drift and evaluating future models. The recommendation is one of the takeaways the guide draws from Cainex, which uses agents to generate hospital billing codes and runs candidate changes across a golden set.